**My event enricher looks up every marketplace named in a plugin event and raises an exception when our marketplace list lacks it. Is that a safe assumption?**

Half of it is. Plugin, version, and marketplace IDs on the Compliance API Activity Feed are the same IDs that the Claude Enterprise Plugins API returns, so comparing them directly is correct and needs no conversion.

The exception is the unsafe part. An event can name a marketplace that the Plugins API doesn't list, such as a marketplace of plugins that Anthropic publishes. Such an event is valid even though `GET /v1/organizations/plugin_marketplaces` has no matching row. Let the enricher keep the event with its marketplace unresolved instead of failing.